Two pieces of text and one selection are what Claude Platform asks for when you bring in a key from AWS for customer-managed encryption keys (CMEK). The first text is a **Display name**, entered alongside the choice of **AWS KMS** before you click **Continue**. The second is the key's ARN, pasted into **KMS key ARN** before you click **Add**. The dialog that collects them opens from the **Add key** button under **Encryption keys** in the Claude Console.